**Three of eight engineers over a $5,000 travel limit**

Overages of $1,753.62, $1,483.49 and $289.35 were what `claude-sonnet-4-6` reported for ENG001, ENG003 and ENG007 after reviewing approved Q3 travel spending. It marked the other five engineers in the range ENG001 to ENG008 as under the standard quarterly travel budget of $5,000. All of the data came from a mock team expense API. The analysis was produced by the Python agent that used regular tool calling on the Claude API, the baseline run in the Claude Cookbook's Programmatic Tool Calling guide published November 24, 2025.